A freelance web developer is recording a short screencast of Claude Code and wants one clean run without the tools from his claude.ai account. Tomorrow he needs them back, so editing a settings file and reverting it feels like too much ceremony. An environment variable covers this case. Launching with `ENABLE_CLAUDEAI_MCP_SERVERS` set to `false` turns off the claude.ai connectors that Claude Code fetches itself, the MCP servers he added on claude.ai:

```bash
ENABLE_CLAUDEAI_MCP_SERVERS=false claude
```

The effect matches setting `"disableClaudeAiConnectors": true` in Claude Code's settings, but it is limited to the current shell session. That makes the variable the better fit for a temporary switch-off, while the `disableClaudeAiConnectors` setting suits someone who wants the fetched connectors off every time.